The error handler in a hiking-route assistant switches on one code field for every failure tied to chat summaries. It crashes when that field is absent, and it discards the summary after a 529.

On-demand compaction (beta, Claude API header `compact-2026-09-04`) needs two separate paths. A 529 `overloaded_error` with `error.details.error_code` equal to `compaction_unavailable` is a transient server problem. It can occur while the API produces a `compaction` block or while it reads one that was sent back, and the remedy is to retry the request.

The 400 errors call for a corrected request, and most have a message saying what to remove or resend. Only some carry an `error.details.error_code` starting with `compaction_`. Parameter errors, such as a field that can't be combined with `compaction`, carry the message only, so the handler should treat the code as optional and always log the message.